**Q: Our escalation matrix is already in a doc. Am I right that product-legal setup lets me just hand that over?**

A: You are. The cold-start-interview skill in Anthropic's claude-for-legal product-legal plugin tells Claude to assume the answer exists somewhere. For information that is probably written down, such as a company description, playbook, escalation matrix, style guide, handbook, jurisdiction list or matter portfolio, Claude is to prompt for a link or a paste before asking you to type from memory.

The default ask for anything longer than a sentence is "Paste a link or a doc, or give me the short version." The skill's reasoning is that an interviewer who makes people retype what they've already written has failed the first job of an interviewer.